Someone who has a question about Claude while building on Claude Platform or trying the models has two places to take it. Visiting https://www.anthropic.com/discord leads to the Discord community. Going to https://support.claude.com/ puts the person in touch with Anthropic's support team. Chatting with Claude itself happens at a separate address, https://claude.ai.